Multiagent orchestration is a feature of Claude Managed Agents meant for jobs with too much work for a single agent to do well. A lead agent breaks the job into pieces and delegates each piece to a specialist that has its own model, prompt, and tools. In Anthropic's example, the lead agent runs an investigation while subagents fan out through deploy history, error logs, metrics, and support tickets.